**I'm building a cost spreadsheet for a little side project on Claude Opus 4.8. I've got $5 in and $25 out per million tokens, but a friend keeps mentioning cheaper bulk jobs and cached prompts. What should I be looking at?**

Open the Claude Platform Pricing page at https://platform.claude.com/docs/en/about-claude/pricing. It holds the full price list, and that includes batch discounts and prompt caching rates.

Your two numbers are the base prices. For Claude Opus 4.8, Batch API requests get a 50% discount on input and output. Prompt caching has its own rates per million tokens (MTok): $6.25 for a 5-minute cache write, $10 for a 1-hour cache write and $0.50 for a cache read. Cache read prices differ by model, so look up each model there.